**Checking regional availability and retirement dates for Claude Models on Google Cloud (Google managed)**

A developer calling Claude through the Google-operated offering, Claude Models on Google Cloud (Google managed), may need two answers: whether a particular Claude model is offered in a given region, and when that model retires. Google Cloud publishes both details, region by region availability and retirement dates, among its pages for Agent Platform, the Google Cloud platform that this offering is part of. To find them, open docs.cloud.google.com/gemini-enterprise-agent-platform/models/partner-models/claude, the page titled "Anthropic Claude models on Agent Platform".